Four source types in the Claude Tag API carry an ID field; a source names where a setting's value comes from. `slack_channel` is the channel and uses `slack_channel_id`. `slack_workspace` is the workspace, or settings stored on its Enterprise Grid, and uses `slack_workspace_id`. `slack_parent_channel` is the channel from which a code channel was started, also with `slack_channel_id`. `slack_grid_channel` is the same channel under another Grid workspace, and its `slack` field holds Slack's own `workspace_id` and `channel_id`. The API is in beta for Claude Enterprise organizations only.